Tomasz teaches an evening course in systems administration and wants a short example of an old-style partner data feed for students to critique.

Anthropic's Code Modernization Playbook offers one as its legacy sample for integration modernization:

```bash
# Original FTP-based Integration
#!/bin/bash
# Partners upload CSV files to FTP every 4 hours
ftp -inv $FTP_SERVER << EOF
user $FTP_USER $FTP_PASS
cd /inbound
mget PARTNER_SHIPMENT_*.csv
bye
EOF

# Process each file sequentially
for file in PARTNER_SHIPMENT_*.csv; do
  ./process_shipment.pl $file  # No error handling
  mv $file ./processed/
done
```

The Bash script logs in to an FTP server and downloads partner CSV files from `/inbound` with `mget`. A loop then hands each file, one after another, to the Perl script `process_shipment.pl` and moves it into `./processed/`. The script's own comments flag what students can discuss: uploads every 4 hours, sequential processing and no error handling.